**Two shapes for web search tool output**

Code that reads a web search tool result block from the Claude API beta Messages endpoint has to handle either a list of results or an error. The list is an array of `BetaWebSearchResultBlock` objects, which hold fields such as `title` and `url`. The error is a single object of type `BetaWebSearchToolResultErrorObject`. The content takes one of these two forms, and the union type that covers both is `BetaWebSearchToolResultBlockContent`.